# Reading ``Invalid `signature` in `thinking` block``

This message comes back with status 400 from Claude models that have preserved thinking, such as `claude-opus-5-6` and `claude-sonnet-5-5`:

```text
messages.1.content.0: Invalid `signature` in `thinking` block. The block is bound to a different conversation. Remove the block, or set `thinking.block_binding.prefix_mismatch_behavior` to "drop_block".
```

It reports a failed prefix check, the Claude API's test that the content ahead of a thinking block still matches what was there when Claude wrote the block. Either something earlier was changed afterward, or a thinking block sitting between others was omitted or moved. Read to the end, because the message can continue by naming what changed. Other errors can look similar.